**Strict validation of a plugin that ships executables**

Kofi publishes a Claude Code plugin that includes a few helper programs in its `bin/` folder. His release check kept failing on those files whenever he asked for the strictest validation, so he had loosened the check and reviewed the output by eye.

He can restore it. Claude Code 2.1.346, released December 11, 2026, changed `claude plugin validate` to report files in a plugin's `bin/` folder as a note, not a warning. Because they are now notes, the `--strict` flag no longer fails on them.

Kofi updates the machine that runs his release check to 2.1.346 or later, confirms the version with `claude --version`, and adds `--strict` back to his `claude plugin validate` step. The files in `bin/` are still reported in the output, only as notes. The change concerns those files alone.